**New to the Anthropic Python SDK. When a request with a custom Agent Skill is rejected, how do I tell Skill problems from other bad requests?**

Catch `anthropic.BadRequestError` around the Messages call and inspect its text. If the string contains `"skill"`, handle it as a Skill-specific error. Anything else should be re-raised so that unrelated failures still surface:

```python
client = anthropic.Anthropic()

try:
    response = client.messages.create(
        model="claude-opus-5-6",
        max_tokens=4096,
        container={
            "skills": [
                {
                    "type": "custom",
                    "skill_id": "skill_01AbCdEfGhIjKlMnOpQrStUv",
                    "version": "latest",
                }
            ]
        },
        messages=[{"role": "user", "content": "Summarize this quarter's figures"}],
        tools=[{"type": "code_execution_20250825", "name": "code_execution"}],
    )
except anthropic.BadRequestError as e:
    if "skill" in str(e):
        print(f"Skill error: {e}")
    else:
        raise
```

Replace the `print` call with your own handling for Skill errors.